To shrink a long Claude Code conversation while holding on to specific details, you can request a summary and say what matters, for instance the API changes and the test commands. Producing that summary requires reading the entire conversation, so on a lengthy session it is itself a large request, and more so after the prompt cache has expired and old context is billed at full price. The command is `/compact` with a focus appended, as in `/compact keep the API changes and the test commands`.